A freelance developer is hired by a musical instrument retailer to sort customer emails automatically. She tests her first attempt on five messages she made up herself, has never logged in to the retailer's help desk software, and cannot say whether the results are any good.

Two prerequisites for ticket routing with the Claude API come from the business's side. One is access to, and familiarity with, the existing support ticketing system. The other is a sample set of historical support tickets for testing.

Her next steps are to ask the retailer for a help desk login, learn how its queues work, and collect a sample of past tickets, such as real questions about cracked guitar necks and late amplifier deliveries, to test Claude's classifications. She also needs the Anthropic SDK installed and a credential for the Claude API.